Reading your key's metadata, and wrapping and unwrapping other keys with it, is what Anthropic can do once you assign the role for Claude's customer-managed encryption keys (CMEK) in Azure Key Vault. Microsoft Graph permissions are not part of what its application asks for. The identity receiving the role must be Anthropic's multitenant application, so disregard any name or client ID sent to you in chat or email. The correct name is `anthropic-cmek-client-us`, with client ID `8635ae1a-3e5d-44e8-a4ed-e0f614466f87`.